**Onboarding memo: the first Ruby script you will run against Claude Managed Agents**

Welcome to the team. Before you touch the release-notes bot, run the script below once so you see how the pieces relate. Managed Agents calls in the Ruby SDK live under `client.beta`, and getting a session running takes two of them in a fixed order.

The first call makes the *agent*, a reusable and versioned definition that holds the model, the system prompt and the tools. The second call opens a *session*, which points at an agent that already exists and at an environment, supplied through `environment_id`.

```ruby
require "anthropic"

client = Anthropic::Client.new

environment = client.beta.environments.create(
  name: "my-dev-env",
  config: {
    type: "cloud",
    networking: {type: "limited", allow_package_managers: true, allow_mcp_servers: true}
  }
)

agent = client.beta.agents.create(
  name: "Coding Assistant",
  model: :"claude-opus-5-6",
  system_: "You are a helpful coding assistant.",
  tools: [
    {
      type: "agent_toolset_20260401",
      default_config: {permission_policy: {type: "auto"}},
      configs: [
        {name: "web_fetch", enabled: false},
        {name: "web_search", enabled: false}
      ]
    }
  ]
)

session = client.beta.sessions.create(
  agent: {type: "agent", id: agent.id, version: agent.version},
  environment_id: environment.id,
  async_tools: {type: "enabled"},
  title: "Quickstart session"
)
puts "Trace: https://platform.claude.com/workspaces/default/agents/sessions/#{session.id}"
```

Two spellings trip up newcomers. The model ID appears as a Symbol, `:"claude-opus-5-6"`, and the prompt keyword ends in an underscore, `system_:`, so that it does not shadow `Kernel#system`.

In the session call, the typed `agent:` hash carries the agent's ID together with its version. The same call also takes `async_tools: {type: "enabled"}` and a `title:` string.

The last line prints a link to the session's trace. It works as written only if your API key belongs to the Default workspace. If your key belongs to another workspace, put that workspace's ID where `default` appears.

One habit to form now: agents persist. Our production code stores `agent.id` during setup and passes it to each new session, and it never calls `agents.create` in the request path.